`required variable CMA_PG_USER is missing a value` is an error that can stop `docker compose up` for self-hosted Claude Managed Agents. The remedy depends on whether the stack is new. For a fresh install, add this line to `.env`:

```text
CMA_PG_USER=cma_server
```

Then start the stack again:

```bash
docker compose up --build -d
```

For an upgrade of an existing stack, leave that line out and apply the upgrade fix for a missing `CMA_PG_USER` that Anthropic documents.